The header `managed-agents-2026-04-01` carries an April 2026 date in its name, but it also covers a beta feature that came out on October 9, 2026. That release was made on the Claude Platform for API accounts. It lets an agent take on large jobs that come in many pieces, and its name is dynamic workflows for Claude Managed Agents.